**When half-finished tool arguments get parsed**

Wei builds a chat interface for a recipe app in which Claude calls tools such as an ingredient lookup. Responses are streamed, so a tool's arguments arrive piece by piece as incomplete JSON. While profiling the app, he wants to know when the library does the work of turning those fragments into parsed values.

The answer depends on his version of the Anthropic Foundry SDK for TypeScript. Version 0.4.0, released on 2026-06-18, changed streaming so that partial tool JSON input is parsed lazily. Partial tool JSON input means the unfinished JSON of a tool's input while the stream is still arriving, and lazy parsing means the work is deferred rather than done up front.

Wei's lockfile shows 0.3.0, from 2026-06-05, which came before this change. To get the lazy behavior, he upgrades to at least 0.4.0 and profiles again.